"A profile built from a forced fit is worse than a sparse profile built from what's actually true." That reasoning governs how Claude handles a maritime, military justice, tribal court, pro bono panel, academic consulting, amicus-only, public international law or international arbitration practice during setup of Anthropic's employment-legal plugin. Rather than assigning a standard category, Claude works from the user's own free-form account and marks each template field as filled, adapted or empty because inapplicable. The instruction comes from the cold-start-interview skill in the claude-for-legal repository.